Can an application running on a Mythos or Fable model receive tool input as it is generated, with no buffering on the server? It can with claude-mythos-preview, claude-mythos-5, claude-mythos-5-1, claude-mythos-5-2, claude-fable-5, claude-fable-5-1 and claude-fable-5-2. These seven join the supported Opus, Sonnet and Haiku models on the list for the Claude API's fine-grained tool streaming, whose input is unvalidated and may be partial or invalid JSON.